# Worked example: predicting which MCP servers survive a managed-mcp.json rollout

An administrator deploys `managed-mcp.json`, the file that gives Claude Code a fixed set of MCP servers, with one server named `github`. The Macs receive it through Jamf, the Windows machines through Intune, and the Linux machines through the company's fleet management tool. A configuration profile on macOS or Group Policy on Windows would work equally well, as would any process that writes to a system path with administrator privileges.

What does each person see from their next launch?

**Priya, working in a terminal.** Her project's `.mcp.json`, her `~/.claude.json` and one of her plugins each define a server, and she can use none of them now. The `--mcp-config` flag won't add them back. The claude.ai connectors that Claude Code used to fetch for her are suppressed, because the administrator hasn't allowed them alongside the managed set. She has `github`, plus any server provided through the `managedMcpServers` managed setting.

**Tom, using the VS Code extension.** Besides `github`, the extension's own server can load. It is an in-process server registered by the app that started the session.

**Lena, using the desktop app.** By the same rule, the desktop app's connectors can still load, and so can the servers she added to the app.

**Marco, who relies on Claude in Chrome.** That built-in server loads only if the administrator allows it alongside the managed set.

**A self-hosted runner with the file deployed.** With Claude Code v2.1.301 or later, `claude-code-remote` can still load there, offering its repository tools and nothing more.